**Claude Desktop 19.9903.1 and Auto mode on Bedrock Mantle**

Claude Desktop 19.9903.1 is the minimum version to have on every device in an Amazon Bedrock Mantle deployment before Claude Code's built-in safety check ends on February 16, 2027. After the check ends, turns in Auto mode can fail on earlier versions. Administrators who install Claude Code on SSH hosts themselves should update those hosts first.